**What "Anthropic-schema client tool" means**

*Can someone unpack "Anthropic-schema client tool"? It sounds like a contradiction: Anthropic's tool, but also the client's?*

The two halves of the name describe two separate responsibilities. "Anthropic-schema" says who designs the interface: Anthropic publishes the tool's schema and trains Claude on it. "Client tool" says where the code runs: your application executes each call and returns the `tool_result`.

Five Claude API tools belong to this group: memory, bash, text editor, computer use, and browser use. They differ from user-defined tools, where you write the schema yourself, and from server tools such as web search, which run on Anthropic's infrastructure with no handler code in your application.